**Q: How do the Zoom plugin's list and delete examples deal with a failed request?**

They throw. In the partner-built Zoom plugin's meeting-lifecycle example, both Node.js functions, `listAllMeetings` and `deleteMeeting`, check `response.ok` right after the `fetch` call. If it is false, they parse the JSON error body and throw an Error containing Zoom's `error.message`. The delete version reads:

```javascript
if (!response.ok) {
  const error = await response.json();
  throw new Error(`Failed to delete meeting: ${error.message}`);
}
```

The listing function differs only in its prefix: `Failed to list meetings: ${error.message}`. Since that check sits inside the pagination loop, a failure on any page stops the loop and the error reaches the caller.